**Finding one Claude Tag workspace from its Slack identifier**

A developer may know only Slack's own identifier for a workspace, such as `T0123ABCD`, and need its Claude Tag record. The beta List Slack Workspaces endpoint of the Claude API handles this lookup: the response's `data` array holds that one workspace, or nothing when it has not been set up. The identifier to send matches `slack.workspace_id` on the workspace object, so the object's `id` is the wrong value here. It goes in the query parameter named `slack_workspace_id`.

```
GET /v1/organizations/claude_tag/slack_workspaces?slack_workspace_id=T0123ABCD
```